A 503 is the response that the claude-quickstarts Slack bridge for Claude Managed Agents gives to a duplicate Anthropic webhook arriving while the first attempt at that event is still running. It does not return 204 in this case. A 204 would acknowledge the event and mark it delivered at a moment when the outcome of the first attempt is still unknown, whereas a non-2xx response such as 503 triggers a retry.